Monthly sales reports for a bakery chain come from an app that has Claude crunch numbers in a sandbox. The app declares `code_execution_20250522`. Its developer now wants shell commands and file handling, and later wants the sandboxed code to call her inventory tool.

Her current version of the Claude API's code execution tool is the legacy one and supports only Python. The later versions add what she needs:

- `code_execution_20250825` adds Bash and file operations.
- `code_execution_20260120` adds programmatic tool calling, which is calling tools from within the sandbox.
- `code_execution_20260521` discloses the per-cell time limit in the tool description.

These three run on Anthropic's infrastructure and need no beta header. The two 2026 versions are capability-keyed: new and old are both current, and she picks according to whether she needs the addition. The Models API lets her code check whether a model accepts code execution.